**Q: I'm building a dashboard that shows who signed up for our Zoom Events and who actually turned up. Which OAuth scopes go with those reports?**

Four report endpoints cover attendance and registration, and each has a read scope of its own. The granular OAuth scopes reference in the partner-built Zoom plugin (in Anthropic's knowledge-work-plugins repository) lists them this way. The event attendance (Live or Lobby) report uses `zoom_events:read:event_attendance`, and the session attendance report uses `zoom_events:read:session_attendance`. For sign-ups, the event registrations report uses `zoom_events:read:event_registration`, while the VOD (video on-demand) channel registration report uses `zoom_events:read:vod_registrations`. Every one of the four is also available with an `:admin` suffix, for example `zoom_events:read:event_attendance:admin`.